**Three reasons apt can't find the Claude desktop app**

A repository entry that was never written, an unsupported architecture, or a repository that can't be reached or verified can each keep apt from finding the Claude desktop app on Linux (beta). For the entry, `sudo cat /etc/apt/sources.list.d/claude-desktop.list` must show the `deb` line; redo the add-repository step when the file is empty or absent. For architecture, `dpkg --print-architecture` must report `amd64` or `arm64`. For access, read the `sudo apt update` output for network or key errors naming `downloads.claude.ai`. The symptom is `E: Unable to locate package claude-desktop`. Should it persist with the repository present and reachable, install a downloaded `.deb` instead.